The Binder Gauntlet guide, part of Anthropic's anthropics/life-sciences repository, offers two examples of what it means for the binder-gauntlet skill's checks to change a selection during a de novo miniprotein binder design run. In one, Claude might drop a candidate because it has a deamidation site in the interface with the target. In the other, Claude might redesign a candidate that has a hydrophobic free face. The guide contrasts both cases with a run in which Claude only writes up the checks at the end.